Priya runs IT purchasing for a mid-sized software firm. Her engineers want an AI model to talk ideas through with and a tool that writes code for them, and she would rather not handle two separate purchases.

An announcement from Anthropic on August 20, 2025 addressed this case. Customers on the Claude Enterprise and Team plans could now upgrade to premium seats, which include more usage and Claude Code, Anthropic's coding agent. The upgrade brings the Claude app and Claude Code together under one subscription, so users can move between ideation and implementation. If Priya's company is on Team or Enterprise, an admin on the plan upgrades the engineers to premium seats, and both tools come with them.